Twenty-four hours after approval is the outer limit, and it always applies. Two shorter limits depend on inactivity: 30 minutes for the clipboard and system shortcuts, and otherwise 2 hours without computer use. Together these three numbers govern how long a computer use approval lasts in Claude Code, following a change made in release 2.1.335.